**Reading a user's state in the Zoom Video SDK for Web**

Five boolean fields describe a user in a session: `bVideoOn`, `muted`, `sharerOn`, `bShareAudioOn` and `isHost`. Identity is carried by `userId`, a number, and `displayName`, a string. One more field, `audio`, takes exactly three values: `''`, `'computer'` or `'phone'`. Together, according to the navigation guide in the Zoom plugin for Claude (anthropics/knowledge-work-plugins), they form the `Participant` interface, which `VideoClient` methods such as `getAllUser()` return.

```js
const client = ZoomVideo.createClient();
const users = client.getAllUser(); // Participant[]
const onPhone = users.filter((user) => user.audio === 'phone');
```